`--server-card` in the MCP Inspector CLI validates the inputs that a Server Card (a remote MCP server's JSON description) declares. A missing required input fails the run with exit `1`, and the error names every missing input and the flag that gives it. A value outside the card's `choices`, or a `--card-var` the remote doesn't declare, fails the same way. Values the card declares secret appear as `********` in these errors and in the error envelope of any later failure, even inside the URL path.